Company ratings, vendor portfolios, threat intelligence, alerts, and findings held in Bitsight can all be pulled directly into a conversation with Claude. The Claude marketplace listing for Bitsight calls this capability "Read Bitsight data". It is provided by the Bitsight MCP server, the component that gives Claude a connection to an organization's Bitsight data and the full Bitsight API.